**`bufferInDays` (TRES Finance rollup rule field)**

`bufferInDays` is an optional field of a TRES Finance rollup rule, the kind of rule that consolidates repetitive sub-transactions into one daily or monthly entry. It sets the number of days to wait for late-arriving transactions, and its default is 0. Like the other optional fields described in the tres-rollup-rules skill for Claude Code, it is set only when needed.

```json
"rule": {
  "internalAccountId": 123,
  "assetId": "ethereum_native",
  "platform": "ETHEREUM",
  "balanceFactor": "OUTFLOW",
  "fees": "ONLY",
  "bufferInDays": 2
}
```